Once a sandbox configuration exists as an environment in Claude Managed Agents (beta), you put it to work by naming it at session creation. The session takes the environment's ID string, which in Python is available as `environment.id` on the created object. That string goes into the `environment_id` argument of `client.beta.sessions.create`, next to the ID of an existing agent:

```python
session = client.beta.sessions.create(
    agent=agent.id,
    environment_id=environment.id,
)
```